**Q: Mapping step in `/claim-chart`, patent mode. What happens?**

A: Step 3 (Map) of the patent workflow in the `/claim-chart` skill, part of Anthropic's litigation-legal plugin, repeats five actions for each claim element and each target, where a target is something like an accused product or a prior art reference. Claude is told to find evidence, quote it verbatim, characterize the mapping with a label such as `literal` or `partial`, assign a state to each cell, and flag open questions. Open questions follow a set form that names both the condition and the missing proof: "This maps if [X]. Need [teardown / source code / deposition / expert] to confirm."